Analyses, run, recommendations and trends are the four endings that distinguish the GEO tools of one Claude Marketplace plugin. Written in full, the tools are `get-jasper-geo-analyses`, `get-jasper-geo-run`, `get-jasper-geo-recommendations` and `get-jasper-geo-trends`. They account for a third of the 12 tools offered by the Jasper plugin for Claude, whose tagline is "Keep every Claude session on-brand."